A wine club's newsletter generator wants to bring back last autumn's tasting-note instructions for Claude. The saved ID yields a 400 error on lookup, and paging through the full listing never turns it up. Nobody remembers removing the item itself, only clearing out its old revisions.

That history explains both symptoms. The item is a custom Agent Skill, and the Skills API's `skills-2025-10-02` beta allowed deleting a Skill's only remaining version. Without the beta header, such a Skill has no current version to return, so `GET /v1/skills/{skill_id}` answers with a 400 error and list responses omit it.

The club has two options. Uploading a version to the same Skill ends the condition, so the Skill can be retrieved and is listed again. If the instructions aren't wanted after all, `DELETE /v1/skills/{skill_id}` still works on the empty Skill.